The `mimeType` field on `ImageContent` and `AudioContent` states the MIME type of the base64-encoded image or audio in the block's `data` field. In the Model Context Protocol (MCP) schema version 2026-07-28 it is required on both types. Support for a given value is not universal: different providers may support different image types and different audio types.

```ts
interface ImageContent {
  type: "image";
  data: string;
  mimeType: string;
  annotations?: Annotations;
  _meta?: MetaObject;
}

interface AudioContent {
  type: "audio";
  data: string;
  mimeType: string;
  annotations?: Annotations;
  _meta?: MetaObject;
}
```